**HTTP success, no error code, but the resumed output looks off. Next move?**

Send the request ID of that response to support. That's the debugging step for an unexpected response on a Claude API request that enables Resumable Messages (beta, header `resumption-2026-10-08`), the feature that resumes an unfinished turn.

Two situations have their own fixes, so rule them out first. If your display shows the same output twice, skip each delta marked `replayed: true` whose output you already showed, while still building the block from every delta. If the request returned a 400 error with a `resumption_` code in `error.details.error_code`, such as `resumption_token_invalid`, apply the fix for that code. For a response that is wrong in some other way, the request ID is what you report.